Write access for the handler's user is a prerequisite to confirm ahead of time when running self-hosted Claude Managed Agents workers (beta) from webhooks. Create the directory the worker will operate in on the machine that hosts the handler, grant that user permission to write there, and only then start the handler. Anthropic's samples use `/workspace` for this purpose, and the Python version passes it as the `workdir` argument:

```python
worker = client.beta.environments.work.worker(workdir="/workspace")
```